**I got a meeting status of 3 in Zoom Client View and assumed it means the SDK is trying to reconnect. Is that what it means?**

No, 3 means disconnected; reconnecting has its own value, 4. The Zoom Meeting SDK Web Client View reports connection state through the `onMeetingStatus` event, and the number arrives in `data.status`. The full mapping is 1 for connecting, 2 for connected, 3 for disconnected and 4 for reconnecting. You listen for it with `ZoomMtg.inMeetingServiceListener`:

```javascript
ZoomMtg.inMeetingServiceListener('onMeetingStatus', (data) => {
  // status: 1=connecting, 2=connected, 3=disconnected, 4=reconnecting
  console.log('Status:', data.status);
});
```